**A diff between downloaded plugin files and API fields shows differences**

Comparing `.claude-plugin/plugin.json` from a downloaded archive with what the Claude Enterprise Plugins API reports can turn up mismatches that are not errors. An unexpectedly long description, even past the 500-character limit for uploaded manifests, may be one skill's full text standing in for the manifest's. A different name, display name, description, or version on a Git-synchronized plugin may come from the marketplace's plugin listing, which always sets `name` and may set the other three. That listing is `marketplace.json`.